**Custom connector URL for a tunneled MCP server**

A custom connector in claude.ai is needed once per MCP server behind a Claude Enterprise MCP tunnel. Its URL joins three parts: the route name, the tunnel domain shown on the tunnel's page, and the server's path.

```text
https://docs.abc123.tunnel.anthropic.com/mcp
```

In this example `docs` is the route name, `abc123.tunnel.anthropic.com` is the tunnel domain, and `/mcp` is the server's path.